Discovery, enforcement and generation are each orchestrated by a separate skill in Tribe AI's Brand Voice plugin for Claude Cowork. In this plugin, a skill supplies domain knowledge and coordinates a workflow. The discovery workflow runs through the skill named `discover-brand`, enforcement through `brand-voice-enforcement`, and generation through `guideline-generation`. Opening any of the three folders shows a `SKILL.md` next to a `references/` folder.